`updateWebhookSubscription` is the JavaScript function in the Zoom plugin's subscriptions reference (Anthropic's knowledge-work-plugins repository) that updates a Zoom webhook subscription. It sends an axios `PATCH` to `https://api.zoom.us/v2/webhooks/options` with `{ events }` as the body, a bearer access token in `Authorization`, and a JSON content type. To add events, the example calls it with the existing events plus the new ones.

```javascript
async function updateWebhookSubscription(accessToken, events) {
  const response = await axios.patch(
    'https://api.zoom.us/v2/webhooks/options',
    { events },
    {
      headers: {
        'Authorization': `Bearer ${accessToken}`,
        'Content-Type': 'application/json'
      }
    }
  );
  return response.data;
}
```